**Archiving a stuck self-hosted session**

Archiving a session in claude.ai/code stops the retries that follow when a proxy blocks the first message of a Claude Code self-hosted session. Left alone, the session keeps that message pending, and a runner able to serve the session's owner picks it up again. Each attempt waits the same way until the proxy is changed. Runners are the processes that run cloud sessions inside your network in self-hosted environments, which are in public beta on Team and Enterprise plans.